**Q: What do I actually get back when I ask the Common Room plugin's compose-outreach skill for a draft? One email?**

A: You get three clearly labeled formats, written to follow the skill's `references/outreach-formats-guide.md`. The email has a subject line and a body of 3–5 sentences. The call script has three parts: an opening of 1–2 sentences, a value bridge of 2–3 sentences tied to a signal (why you're calling and why now), and a single low-friction ask such as a 15-minute call. The LinkedIn message stays under 300 characters and is warm, personal and free of any pitch. For tone, the skill tells Claude to be warm and conversational for inbound or community signals, and more formal for cold or executive outreach.